# Worked example: an Okta organization removes the Connect step for a connector

An administrator runs Claude Desktop on 3P with Okta as the identity provider. A remote MCP server is already listed in `managedMcpServers`, and everyone has to press Connect to use it. The administrator decides on `oauth.enterpriseManaged`, a boolean in Bring your own client OAuth that makes the identity provider confirm each person to the server.

**Values from the connector's service.** The setting requires three values, and all of them come from the service behind the connector: a `clientId`, one `authorizationServer`, and an API `scope`. `authorizationServer` is always written as a JSON array of issuer URLs, so here it is an array with one element. `scope` is a space-separated string.

```json
{
  "name": "example-connector",
  "transport": "http",
  "url": "https://mcp.example.com/mcp",
  "oauth": {
    "mode": "byo",
    "clientId": "<client-id-from-the-service>",
    "authorizationServer": ["https://auth.example.com"],
    "scope": "<api-scope>",
    "enterpriseManaged": true
  }
}
```

**The app's own sign-in.** Next the administrator checks how people sign in to Claude Desktop. Two arrangements qualify. The first is `inferenceIdpOidc` with `bearerTokenType` set to `access_token`. The second is `bootstrapOidc` with a `clientId` whose ID tokens the organization's gateway never gets. This organization uses the first. The administrator confirms that its `scopes` include `openid`, `profile`, `email` and `offline_access`.

**The Okta side.** The identity provider must let the app sign-in client connect to the service. In Okta the administrator makes that client an AI agent with `Client ID only`.

**Result.** Okta confirms each person to the MCP server and nobody presses Connect. If Okta cannot confirm someone, that person presses Connect as before.